"Talk with Claude" starts a voice call in Claude Duet for Mac, and so does the shortcut Control-Command-T. The call keeps listening while the user works in other apps, for up to an hour, and after the window is minimized or closed or the app is hidden. It ends sooner if nobody speaks. Locking the Mac or putting it to sleep also ends it. What's said on the call, including by people nearby, can be saved in the chat, so those people should be told before it starts.